The Batch API gives Claude Opus 4.6 requests a 50% discount, and the discount covers input tokens and output tokens alike. Base prices for the model are $5 / MTok for input and $25 / MTok for output, where MTok means one million tokens. Halving them gives batch rates of $2.50 per million input tokens and $12.50 per million output tokens.